**MCP connector, Anthropic Go SDK: what one call carries**

MCP connector is the beta Claude API feature through which Claude uses tools hosted on a remote MCP server. In Go, everything travels in one `client.Beta.Messages.New` call. `MCPServers` gives the server's URL and name, and `Tools` holds a `BetaMCPToolsetParam` naming that same server. Both parts are required, and neither is enough alone.

```go
response, err := client.Beta.Messages.New(ctx, anthropic.BetaMessageNewParams{
    Model:     "claude-opus-5-6",
    MaxTokens: 16000,
    Betas:     []anthropic.AnthropicBeta{anthropic.AnthropicBetaMCPClient2025_11_20},
    MCPServers: []anthropic.BetaRequestMCPServerURLDefinitionParam{
        {URL: "https://mcp.example.com/mcp", Name: "my-server"},
    },
    Tools: []anthropic.BetaToolUnionParam{
        {OfMCPToolset: &anthropic.BetaMCPToolsetParam{MCPServerName: "my-server"}},
    },
    Messages: []anthropic.BetaMessageParam{
        anthropic.NewBetaUserMessage(anthropic.NewBetaTextBlock("List my open tickets")),
    },
})
```